**A dispatcher that only knows your custom tools**

A tool loop that routes each `tool_use` block to one of your custom functions will meet a name it can't route: `wait`. Such a call may appear before any slow job has started. It may also result from forced tool use where that is allowed, since `tool_choice` `any` may select it and `tool_choice` `tool` may name it. Add a handler as soon as you declare the Claude API's wait tool, `wait_20261101`, for async tools on a supporting model.